After a call to `/v1/compliance/activities?limit=2` has returned the newest activities from Anthropic's Compliance API, the entries that come before them in time need a second request. Copy `last_id` from the first response, unmodified, into a variable and run:

```bash
curl --fail-with-body -sS -G \
  "https://api.anthropic.com/v1/compliance/activities" \
  -H "x-api-key: $ANTHROPIC_COMPLIANCE_ACCESS_KEY" \
  -H "anthropic-version: 2026-10-21" \
  --data-urlencode "limit=2" \
  --data-urlencode "after_id=$LAST_ID"
```

Stepping back a page in the Activity Feed uses `first_id` instead, supplied as `before_id`. Only one of the two cursor parameters is allowed per request.